**Q: Our JWKS hostname is registered in public DNS, but it points at a private address inside our network. Will Anthropic take it as `jwks.url`?**

No. In Workload Identity Federation, any `issuer_url`, `jwks.discovery_base` or `jwks.url` that Anthropic connects to must meet all of these constraints:

- The scheme is `https`.
- The port is `443`, either written out or left as the default.
- The host is a public DNS hostname that resolves to public IP addresses. IP literals aren't accepted.

Your hostname fails the resolution requirement. A URL validation failure returns `400 invalid_request_error`, and the message starts with the name of the offending field, for example:

```text
issuer_url: url must use https scheme
```